**Q: How would I make Claude Code run `npm test` and refuse to close a task when the tests fail?**

Attach a command hook to the `TaskCompleted` event, which runs when a task is being marked as completed. The script reads the event's JSON from stdin and takes the task's title from `task_subject`:

```bash
#!/bin/bash
INPUT=$(cat)
TASK_SUBJECT=$(echo "$INPUT" | jq -r '.task_subject')

# Run the test suite
if ! npm test 2>&1; then
  echo "Tests not passing. Fix failing tests before completing: $TASK_SUBJECT" >&2
  exit 2
fi

exit 0
```

When `npm test` fails, the script writes a message naming the task to stderr and exits with code 2. Claude Code then doesn't mark the task as completed and feeds that message back to the model. When the tests pass, the script ends with `exit 0`.